Archiving a Managed Agents memory store on Amazon Bedrock (Claude API beta) moves its last-changed timestamp, though it does so the first time only. That timestamp is the `updated_at` field. To check whether a store has been archived at all, look at a separate field: a null value in `archived_at` means the store hasn't been archived, and a date-time says when it was.